**Both our sessions and our own scripts touch the same memory store. Which field tells the writers apart?**

Read `created_by` on the memory version. Claude Managed Agents stores an immutable version (ID prefix `memver_`) for each create, update or delete of a memory, and each version records who was responsible. The `created_by` value is an actor object whose `type` is one of three values: `session_actor`, `api_actor` or `user_actor`. To inspect it with the Python SDK, where `store` and `mem` are your store and memory objects:

```python
for v in client.beta.memory_stores.memory_versions.list(store.id, memory_id=mem.id):
    print(v.id, v.operation, v.created_by)
```

Attribution survives redaction, which scrubs a version's content but preserves the actor and timestamps. Memory stores are a public beta feature.